# How to connect a self-hosted GitLab or Bitbucket Data Center server to /ship

`/ship` is the Claude Code command that opens a pull request, has Claude review it, and then starts a watch, meaning Claude's ongoing work on checks, conflicts, and comments. `/steward` starts a watch without the review. Both commands can talk to your company's own GitLab or Bitbucket Data Center server, with Claude Code v2.1.348 or later.

**Check eligibility first.** The connection doesn't work with a Claude API key, a cloud provider, a Claude apps gateway, or a HIPAA-ready organization. GitHub Enterprise takes a different route: run `gh auth login` with `--hostname <host>` using the GitHub CLI.

**Decide whether you trust the server.** `/ship` and `/steward` send your saved password or token to its web API. You can stop this by opening `~/.claude.json` and changing `yes` to `no` under `codeHostReads`.

Then work through these steps in the Claude Code CLI:

1. Get your change ready. Connecting isn't a separate dry run, since `/ship` goes on to the commit and push. Stash files that don't belong in the pull request, and look inside your files for secrets.
2. Type the command with the address of the repository's page:

   ```
   /ship https://git.example.com/team/app
   ```

3. Select **Yes** when Claude Code asks about your server. The question can come now or after step 4. Accepting the preselected answer makes `/ship` skip its own commit and push.
4. Supply a token. When a dialog requests one, create it and paste it into the dialog. When `/ship` prints steps to create and save a token instead, carry them out in another terminal, let Claude's review finish, and type the same `/ship` command again.